**Q: Does the Claude for Healthcare contracts skill's document server need the network? I'd like to set it up on an airgapped machine.**

The documents server makes no outbound network connections itself, and text extraction shells out to `lit` (liteparse) and `pdftotext`, which are local. OCR is the exception. The first time liteparse's OCR path runs, it fetches a tesseract language file, `eng.traineddata`, of about 15 MB from a CDN and caches it under `~/Library/Application Support/tesseract-rs/tessdata/` or the platform equivalent. On an airgapped host, you have to pre-stage that file. Extraction with `--no-ocr` is network-free.